The operations lead at a publishing house has been sending staff a survey to learn which integrations and add-ons people actually use with Claude, and replies trickle in slowly. A developer on her team can pull activity data in code with the Anthropic TypeScript SDK's beta organization analytics resource, which has one method for connectors and another for plugins.

Connector activity comes from `client.beta.organization.analytics.connectors.list({ ...params })`. It sends GET /v1/organizations/analytics/connectors and returns `BetaAnalyticsConnectorActivitiesPageCursor`. Plugin activity comes from `client.beta.organization.analytics.plugins.list({ ...params })`, which sends GET /v1/organizations/analytics/plugins and returns `BetaAnalyticsPluginActivitiesPageCursor`. Both return types are page cursors, that is, paged lists of results.

```typescript
// client: Anthropic TypeScript SDK client; params: request parameters
const connectorActivity = await client.beta.organization.analytics.connectors.list({ ...params });
const pluginActivity = await client.beta.organization.analytics.plugins.list({ ...params });
```

The analytics `plugins` method differs from `client.beta.organization.plugins.list`, which calls GET /v1/organizations/plugins and returns `BetaPluginsPageCursor`.